**What an embedded Zoom meeting needs at setup**

Placing a Zoom meeting inside one element of a web page requires telling the Zoom Meeting SDK for Web which element will hold it. In Component View, the SDK's embeddable mode, that container goes in `zoomAppRoot`, the only option that `await client.init()` requires. Everything else is a choice. For 720p video there is `enableHD`, and for 1080p `enableFullHD`. Automatic media fixes (`patchJsMedia`), cleanup when the page unloads (`leaveOnPageUnload`) and debug logging (`debug`) stay off unless set, and `language` accepts codes like `'en-US'`.

```ts
await client.init({
  zoomAppRoot: document.getElementById('meetingSDKElement')!,
  language: 'en-US',
  patchJsMedia: true,
  leaveOnPageUnload: true,
});
```